One flat surcharge for "storing context for later" is how a wedding-planner chatbot's cost script treats reused prompts. The figure is wrong whenever some of that context is kept for a few minutes and some for an hour.

Prompt caching on the Claude API bills cache writes by duration, and `usage.cache_creation` reports them separately. Tokens in `ephemeral_5m_input_tokens` cost 1.25x the model's input price, while tokens in `ephemeral_1h_input_tokens` cost 2x. Because `cache_creation` can be empty, Python code should fall back to zero. Here `response` is the result of `client.messages.create(...)` on Claude Opus 5.5:

```python
INPUT_PER_MTOK = 4.00  # Claude Opus 5.5
cache_writes = response.usage.cache_creation
writes_1h = cache_writes.ephemeral_1h_input_tokens if cache_writes else 0
writes_5m = cache_writes.ephemeral_5m_input_tokens if cache_writes else 0
write_cost = (
    writes_1h * INPUT_PER_MTOK * 2.0
    + writes_5m * INPUT_PER_MTOK * 1.25
) / 1_000_000
```

This covers the writes only. Uncached input, cache reads and output are priced separately.